Scripts that assemble a prompt from a file or variable should test that the content isn't empty before invoking Claude Code. Messages lacking visible text are rejected by the API, so in non-interactive mode a prompt of only spaces, tabs, or newlines is never sent (v2.1.229 and later). Whether the blank text was an argument to `claude -p` or piped on stdin, `claude` exits with:

```text
Error: Input contained only whitespace. Provide a prompt with text through stdin or as a prompt argument when using --print
```